Aisha is connecting her law firm's ticketing tool to Claude's queue of cap-raise requests. She cannot find how much each person asked for, and since the tool already messages staff, she wants to avoid a second notice.

In the Claude Enterprise Admin API (public beta, Enterprise organizations with usage credits enabled), a spend limit increase request carries no requested amount. The admin chooses the new limit on approval through the required `amount` field, a non-negative integer decimal string in minor units. The body of `POST /v1/organizations/spend_limit_increase_requests/{spend_limit_increase_request_id}/approve`, which needs the `write:spend_limits` scope, also takes two optional fields. `period` defaults to `"monthly"`. `suppress_notification` defaults to `false`, and setting it to `true` stops Anthropic from emailing the member about the approval.

```json
{"amount": "75000", "suppress_notification": true}
```

Her ticket form therefore needs an amount box for the approver to fill in.